`claude_artifact_connector_share_created` is a Claude Compliance API activity (from `GET /v1/compliance/activities`) recording that a member turned on Live sharing for one of their connectors on an artifact. A connector here is an MCP server. Once it is shared, the calls that the member approved run with that member's access when other people view the artifact, as far as the organization's sharing settings allow. Results of those calls can be saved in the artifact.